**Q: How does Claude find out which tools my LangChain XML agent has? I have a Python list of tool objects and don't see how it gets into the prompt.**

The list has to be rendered as text, one `tool_name: tool_description` line per tool. The Claude Cookbook tutorial "Claude RAG agents with LangChain v1" (March 14, 2024, langchain 0.1.11) does it with a small function:

```python
def convert_tools(tools):
    return "\n".join([f"{tool.name}: {tool.description}" for tool in tools])
```

The resulting string then fills the `tools` variable of the `hwchase17/xml-agent-convo` prompt, the prebuilt LangChain hub prompt for conversational XML agents:

```python
prompt.partial(tools=convert_tools(tools))
```

That `prompt.partial(...)` call is one stage of the agent's chain, sitting between the input mapping and the LLM.